`block_binding: Extra inputs are not permitted` is how the 400 error message ends when a Claude Messages API request includes `thinking.block_binding` but lacks the beta header that the field needs. This is the current behavior. The error is no sign that the preserved-thinking check (the comparison of replayed `thinking` blocks against the conversation that produced them) was run. The missing line is:

```http
anthropic-beta: thinking-binding-controls-2026-08-01
```